**Q: Can my executor silently skip a call to a browser member I've disabled?**

It can decline to run the call, but it has to reply. If Claude names a member of the browser use toolset (`browser_toolset_20260801`) that you disabled, or one your executor doesn't implement, answer that block with an error result instead of dropping it. On the Claude API an unanswered call causes the next request to be rejected. An error result for an unimplemented member could look like this:

```json
{
  "type": "tool_result",
  "tool_use_id": "toolu_01UvHU5cDyTZ2vXKf5wCkPqR",
  "toolset_name": "browser",
  "content": "Error: Unknown or unimplemented member: find",
  "is_error": true
}
```

In Python, a convenient approach is to have the dispatcher raise `ValueError` for unknown names and convert the exception into this result.